**Keeping code formatted and linted as Claude Code edits it**

Formatting and linting can happen automatically through Claude Code hooks, commands triggered by events such as a file edit. The right hook depends on which tool a project has configured. For Python projects with a Ruff or Black config, the suggestion is to auto-format Python. Where Prettier is configured, it is auto-format on Edit/Write, and where ESLint is configured, auto-lint on Edit/Write. These pairings come from the detection-to-recommendation quick reference of the claude-automation-recommender skill in the claude-code-setup plugin.